**If Claude Code looks like it's heading the wrong way, it's better to stop it early than let it finish, right?**

Right, according to Anthropic's November 2025 article on YC startups. Vulcan Technologies CEO Tanner Jones advised: "Try to scrutinize the chain of thought and watch what it's doing. Have your finger on the trigger to escape and interrupt any bad behavior." The article added that this becomes especially important when running multiple Claude Code instances. Catching a wrong direction within the first few tool calls saves significantly more time than letting Claude Code complete an entire misguided approach.